Samir administers the Slack workspace for a retail company with very different channels. The merchandising team wants an active helper that takes work off their hands. The leadership planning channel wants an assistant that stays mostly quiet and does little unprompted. Samir worries that he will have to pick one behavior for everyone.

Claude Tag does not force that choice. It adds Claude to channels in a team workspace like Slack and is available for Team and Enterprise accounts. In each individual channel that Claude is added to, the organization can decide three things: what Claude works on, how often it chimes in, and how much it can do on its own. Samir can let Claude speak up often and act more independently for merchandising, while keeping it narrower and quieter in the planning channel.